The prefix check's 400 error should pass through intermediaries unhidden. On Claude models with preserved thinking, a Claude API request fails this check when a change to the system prompt, tools or an earlier message has invalidated later thinking, and it can then get a 400. A library, proxy or gateway that rewrites requests is changing history that belongs to someone else, who might have no way to see or repair the change. For that reason such code should let the error reach the caller.